**If I only call the agents and environments endpoints and skip sessions, does Managed Agents count as HIPAA-eligible?**

It doesn't. Claude Managed Agents (beta) is not eligible for HIPAA, and that status applies to all of its sub-features. The endpoints it covers are:

- `/v1/agents`
- `/v1/sessions`
- `/v1/environments`

Because all three are included, limiting yourself to one or two of them leaves the status the same. Agents built visually in the Claude Console are Managed Agents too, so they are covered as well. A workload that requires HIPAA eligibility should not rely on Managed Agents. The exception you may have seen for self-hosted Managed Agents under Legacy ZDR concerns zero data retention, which is a separate status from HIPAA eligibility.